**A system prompt rebuilt on every request, running on Amazon Bedrock**

Consider an application on Amazon Bedrock that regenerates its `system` text between turns and resends earlier thinking blocks. Once it moves from Claude Mythos 5.1 to Claude Mythos 5.2, those requests get a 400 error, which is a breaking change on that platform. Edits to `tools` or to earlier messages lead to the same result. Test such code using `claude-mythos-5-2` as the model. The mechanism that rejects these requests is called the prefix check.